# Decision guide: which registry-browser step applies?

In Anthropic's anthropics/claude-for-legal repository, the Legal Builder Hub plugin includes a skill named registry-browser for finding community legal skills in watched registries, the skill collections on a user's watchlist. Its stated purpose is "Search, preview, decide." The workflow runs through five steps: fetch registry indexes, search, present matches, preview the full `SKILL.md` (the file that defines a skill), and add a registry. The first and last steps each turn on a question.

**What kind of registry is being indexed?**

- If it is a GitHub repo, the skill tells Claude to fetch the listing of the `skills/` directory along with the name and description from each `SKILL.md` frontmatter, the metadata block at the top of the file.
- If it is a marketplace-style registry, the instruction is to fetch the index.

**Does the user have a URL for a registry that is missing from the watchlist?**

- If so, the fifth step applies. Claude is told to fetch the URL and validate that it is a skills repo. Either `skills/` or `.claude-plugin/` satisfies that check.
- Claude is then told to show the user what is in the registry.
- If the user confirms, the registry is added to the watched registries in `~/.claude/plugins/config/claude-for-legal/legal-builder-hub/CLAUDE.md`.
- If the user has no such URL, the first four steps cover the task: fetching, searching, presenting matches and previewing.